A developer at a gym-scheduling company has finished writing a new key policy that lets only the member-support Claude workspace use the company's encryption key. The JSON is ready in an editor, and the key already exists in AWS, but the key's page doesn't show an obvious place to paste it.

For customer-managed encryption keys (CMEK) on Claude Platform, the policy of an existing key is replaced in the AWS KMS console:

1. Go to https://console.aws.amazon.com/kms, open the key and click the **Key policy** tab.
2. Click **Switch to policy view** if that option appears.
3. Click **Edit**.
4. Replace the JSON with the new key policy.
5. Click **Save changes**.

The pasted JSON is the key policy, containing the workspace-limited `AllowAnthropicCMEKCrypto` statement with the organization ID and workspace compartment IDs filled in. A key that already protects data needs one more statement in that policy.